**Q: I already ran the Skilljar import into Claude Academy, but I had one course nearly done on anthropic.skilljar.com. Is it too late to finish it there?**

No, as long as you leave enough time. Finish the course on anthropic.skilljar.com at least two days before the site closes in early December, and it will show as completed in Claude Academy even though you've already imported.

The other option is to start the course again in Claude Academy. Your position inside an unfinished Skilljar course doesn't carry over in the import, so you can't resume partway through in Academy.